**I'd like to group Claude Tag Activity Feed events by Bundle. Is there one field I can key on for credentials, domain entries and attachments alike?**

Use `profile_id`. The feed calls a Claude Tag Bundle a "proxy profile", and the Claude Tag events prefixed `ccr_agent_proxy_` hold the Bundle's `id` in that field. That spans the `ccr_agent_proxy_profile_` events for attaching, detaching and editing a Bundle, the `ccr_agent_proxy_credential_` events, and the `ccr_agent_proxy_rule_` events.

One exception needs handling: events for some replaced secrets don't hold the Bundle's `id` in `profile_id`. Give your grouping logic a fallback bucket for those. The Claude Tag API is a beta for Claude Enterprise organizations only.